Finding out what drives a YouTube channel's reach, watch time, retention and subscribers requires looking at the channel's data. One plugin in the Claude marketplace is described as doing this work by analyzing YouTube Studio together with authorized channel reports. Its name is YouTube Analytics - Automations.app, and those four measures are the ones its listing says it tries to explain.